A new tool name is one of two fallbacks for changing a tool definition mid-conversation without the `inline-tools-2026-09-15` beta of the Claude API. The changed description or schema is offered under that new name. The second fallback is to keep the first-sent bytes for the life of the conversation and accept that the definition is stale. Both protect preserved thinking, the check on models such as Opus 5.5+ and Claude Haiku 5.5 that invalidates `thinking` blocks when the tools sent earlier are altered.